A plugin's scan history settles what to do once a self-chosen waiting period, for instance 1 hour, runs out without a usable content scan result from the Claude Plugins API. Where some version has received `pass` or `warn` at any time, leave it and try again later. Where no version ever has, obtain a new scan. This is the stopping rule for a version that keeps reading `errored` with the reason `scan_unavailable`, a value that has hyphens in place of underscores under the `ce-plugins-2026-09-01` beta.